An agency's operations manager is asked to approve letting an AI agent edit client websites. He has three worries: whether it could exceed the access his team has, whether it would follow house rules for building, and whether anyone could see afterward what it did.

The Webflow listing on the Claude marketplace addresses each one under the statement "Control stays with you." According to the listing, agents using Webflow MCP, the connection between Claude and Webflow, work inside the roles and permissions that the Webflow workspace already has. They follow Agent Instructions, which the user writes to tell agents how the site should be built. Every action is recorded in the site activity log. The manager's practical steps are to write the Agent Instructions with the agency's rules and to check the activity log for what was done.